After his accounting assistant asks a server for updates, Henrik has it sleep two seconds and then assume that it is signed up. He worries that the guess is wrong, or that a real update could slip in before the confirmation.

The Model Context Protocol (MCP), version 2026-07-28, gives a definite signal. When an MCP client sends `subscriptions/listen` to open a notification stream, the MCP server acknowledges it with a `notifications/subscriptions/acknowledged` message. That message is the first one carrying the subscription's ID in `_meta`, under `io.modelcontextprotocol/subscriptionId`. The server sends no other notification for that subscription before the acknowledgment.

Henrik can remove the sleep. His client waits for `notifications/subscriptions/acknowledged` with the ID matching its `subscriptions/listen` request, then treats later messages with that ID as change notifications for the subscription.